Enterprise-managed authorization is a Claude feature that Anthropic announced on June 18, 2026. It lets admins provision Model Context Protocol (MCP) connectors for their whole organization through their identity provider (IdP), starting with Okta. Connectors give Claude context from the tools that teams already use. Authorization for them is configured centrally by the organization, and users get connector access automatically the first time they log in.